**Q: I'm new to our groundcover setup and don't know what the telemetry looks like or which custom attributes exist. Am I right that the groundcover plugin for Claude has something for exploring that before writing a query?**

Yes, that is the job of the component named `discovery` in the groundcover plugin for Claude. According to the plugin's listing in the Claude plugin marketplace, `discovery` is used to discover groundcover fields, values, entities, metrics and signal shape, and this step comes before writing a precise read-only query. Your situation matches its listed uses, which include unfamiliar data, custom attributes and infrastructure-specific telemetry. Composing the more complex queries belongs to a separate component of the same plugin, `gcql-advanced`, which writes non-simple gcQL for groundcover's read-only public query tools.